# Before and after: what a Managed Agents client can assume once async tools are on

Without async tools, a Claude Managed Agents agent does nothing else until its tool calls have results. With `async_tools={"type": "enabled"}`, set at session creation on a supported model and platform, it keeps working and can start scripts that make calls. Several client assumptions need another look.

**Finding calls that need an answer.** An idle event is no longer a full list. A call can be waiting on you while the session is `running`, so after a reconnect read the event history (`client.beta.sessions.events.list` in Python) and remember the event IDs you've handled. A restart erases that memory, and the history lists answered calls as well, so compare against a record of your own before starting anything. Send a recorded call's result when you have it. If the work was lost, send an error result saying that the outcome is unknown.

**Talking during `requires_action`.** The session takes a `user.message` in this state, optionally followed by a `system.message` in the same request. The call remains open and unanswered, except after some stops. The reply can come before or after the open calls end, can wait for script output, or may never appear as an `agent.message`.

**Outcome timing.** An outcome evaluation is deferred until all scripts are closed or a stop ends the turn.

**Time limits, which don't change.** `bash` gets about 5 minutes, and a custom tool served through `EnvironmentWorker` or the session tool runner gets 325 seconds. For longer work, answer a custom tool from your own code without either helper, which has no limit.